**Our `us` key shows `failed`. If we wait, will it retry? Or do we need a brand-new key?**

Waiting won't help, and a new key isn't required. In Google-managed data controls, the beta Claude API settings for Claude on Google Cloud's Agent Platform, a `failed` status for a customer-managed encryption key (CMEK) means the region gave up retrying validation before the configured key passed. Read the status's `error` string, which explains why the region cannot use that key. Validation restarts when you send the region a key again, and the same key is allowed. If the failed key was a replacement, `effective_external_key_id` shows the previous key, which the region still applies.